Hamid tests checkout flows for an online bookshop from his editor, with Claude clicking through pages in the browser. He used to approve browser steps, but after an update the questions stopped, and he wants to know what governs them now.

The browser feature is Claude in Chrome. In VS Code, Claude Code 2.1.349 changed it to follow the session's permission mode, the setting that decides when Claude asks before acting. The change applies when Claude in Chrome is enabled by default. Under it, auto mode and bypass mode no longer ask before browser actions. Hamid has Claude in Chrome enabled by default and runs his VS Code session in auto mode, which accounts for the missing prompts. The permission mode he picks for a session is now the thing to check before browser work begins.